A restaurant ordering assistant tells Claude mid-chat that the kitchen has run out of salmon, using an instruction inserted between customer turns. A reviewer flags these inserted notes as a threat to the reasoning carried over from earlier turns and proposes deleting them once they are stale.

The notes are safe where they are. On the Claude API, a prefix check verifies that the conversation before a replayed thinking block is unchanged. Mid-conversation `role: "system"` messages do not fail it when they are left in place and replayed verbatim. The same holds for turn-scoped messages that have been cleared: they pass as long as they stay in position with the same content. The allowance depends on both conditions, so the proposed deletion falls outside it. The assistant should keep the salmon note in the stored history and resend it word for word on each later request.